**`ask` and `deny` on a custom tool call (Claude Managed Agents beta, Ruby SDK)**

`ask` and `deny` are values of `evaluated_permission` that change what a Ruby client may do with an `agent.custom_tool_use` event, the form in which a custom tool call arrives. Custom tools are run by your own code, and this field is read before any other step.

| Value | Required handling |
|---|---|
| `ask` | Confirm the call first, then run the tool |
| `deny` | Do not run the tool, and send no answer |

A denied call therefore gets no `user.custom_tool_result` event from the client.